**Q: I thought nested sessions in the Code tab weren't available on third-party deployments of Claude Desktop. One just showed up indented in my sidebar. What changed?**

That limit held in v2.42304.0 (2026-10-15), but Claude Desktop v3.1623.0 (2026-10-20) brought nested sessions to the Code tab of third-party (3P) deployments, for local and SSH sessions. A nested session is a separate session that Claude starts for a task. It appears under the original session in the sidebar and reports back to that session.

Keep usage in mind: each nested session sends its own requests to your organization's inference provider, in addition to the requests from the session that started it.